**Workspace search in Claude Tag**

Workspace search lets Claude Tag search public Slack channels by keyword, the same way any Slack user can. Claude can't read a channel's full history unless it has been added there. No setting turns workspace search off, but the **Channels Claude can search** setting narrows it to channels Claude is in. In channels that include guests, search is unavailable, and no setting enables it.